**Comparison: webhooks and WebSockets for a Zoom backend**

A backend that works with Zoom often acts on Zoom resources and also listens for events. The `zoom-general` skill, part of the partner-built Zoom plugin for Claude in `anthropics/knowledge-work-plugins`, treats these as separate routing questions.

The acting side goes to `zoom-rest-api`. That skill is the route for managing meeting resources and getting browser join links, tasks that should not be sent to a Meeting SDK join implementation. It is also the route for deterministic backend automation, account/user configuration, reporting and scheduled jobs, because REST provides explicit request/response control and repeatable behavior. Two limits apply. MCP-only routing (MCP is the Model Context Protocol path for AI agents) must not replace deterministic backend APIs. And when choosing between SDK and REST, the REST path covers only resource management, reporting or link distribution, unless the user explicitly asks for a mixed architecture.

The listening side has two options, both of which receive event notifications. `zoom-general` compares them this way:

| Aspect | webhooks | `zoom-websockets` |
|---|---|---|
| Connection | HTTP POST to your endpoint | Persistent WebSocket |
| Latency | Higher | Lower |
| Security | Requires public endpoint | No exposed endpoint |
| Setup | Simpler | More complex |
| Best for | Most use cases | Real-time, security-sensitive |

Read as a trade, webhooks cost more latency and a public endpoint in return for easier setup, and the skill rates them best for most use cases. A persistent WebSocket takes more work to set up, and in return events arrive with lower latency and the developer exposes no endpoint.